**Q: Is there an approved-vendor list of identity providers for Claude Platform OAuth? Ours isn't a big name.**

What matters is the standard, not the brand: any OpenID Connect issuer works. The mechanism is Workload Identity Federation, which lets your back end take a token issued by your identity provider and use it to authenticate the requests it sends to `auth.claude.com`.

Anthropic publishes guides for common identity providers, but a provider without its own guide still qualifies as long as it's an OpenID Connect issuer. If you plan to offer Linked billing, where customers pay for Claude usage through their own Claude organization, an identity provider that issues tokens to your back end is required alongside the OAuth app. Claude Platform OAuth is a Beta Service and can change.